**Which requests belong in batch and which should stay live?**

*New to the Claude API here. We have a chat feature, a nightly report job and some one-off data cleanup, all sent the same way. How do I decide what to move to save money?*

Ask one question about each request: is anyone waiting on the answer? If nobody is, send it through the Batch API, which charges half price in return for delivering results any time within 24 hours. If someone is waiting, leave it on the interactive path. In your case, the chat feature stays interactive because a user is sitting there, while the nightly report and the cleanup work go to batch as long as a 24-hour turnaround suits them.